**Why tracing settings vanish from a copied Python client**

Copying an Anthropic Python SDK client with only `{"conversation_id": "conv_42"}` as its OpenTelemetry value drops the settings that the original had, such as its tracer provider. The copy comes from `with_options()`, and that method swaps out the entire `open_telemetry` option instead of merging keys. Build the new value from `client.open_telemetry` to keep them. The ID is exported in both content modes (`metadata_only` and `content`), so it must not contain secrets or personal data.

```python
from anthropic import Anthropic
from opentelemetry.sdk.trace import TracerProvider

provider = TracerProvider()
client = Anthropic(open_telemetry={"tracer_provider": provider})

conversation_client = client.with_options(
    open_telemetry={**client.open_telemetry, "conversation_id": "conv_42"}
)
message = conversation_client.messages.create(
    model="claude-opus-5-6",
    max_tokens=1024,
    messages=[{"role": "user", "content": "Hello, Claude"}],
)
```